A contract term decided one verdict in the audit of a sample support desk on 2026-10-08. In that fictional scenario the outside insurer Harbor Mutual runs one of the agents and needs the claim transcript to be the customer's own conversation with it. For that reason the agent was not folded into the main agent, and the handoff to it, `handoff_to_claims`, was retained. Anthropic's single-agent-loop-kit repository shows the outcome in its support-desk example plan as the verdict `keep` for the `claims` subagent.